Every failed session in a tabletop-game master bot gets a label in the developer's spreadsheet: "minor" for short campaigns, "severe" for long ones. The bot runs on Claude Opus 5.5, and the labels give no hint about what to fix.

The failures come from preserved thinking. Each `thinking` block's `signature` records the `system` prompt, the `tools` and the earlier messages, and the Claude API requires a match when the block is replayed. A preserved-thinking migration grades problems in severity tiers 0 to 4, and a tier belongs to the cause of an edit, not to any one conversation.

So the developer should label causes. A system prompt re-rendered with the current date is Tier 1 (accidental) in every campaign it touches. Rolling truncation is Tier 3 (recurring), whether it broke a short session or a long one.